**Judging a new model on your own tasks in minutes**

Published scores for a freshly released model reveal little about how it handles one scientist's work, and releases are frequent. A personal benchmark that can be rerun answers the question within minutes, on the tasks that matter to that scientist. It pairs with a decision, made ahead of time, about what to do once a model proves better. Building such a benchmark is part of AI Fluency for Scientists, the beta course on Claude Academy.